When Anthropic's verification of a Google Cloud KMS key fails during setup of customer-managed encryption keys (CMEK) for Claude, check the key's labels. The check can't pass unless one of them names your Anthropic organization and carries the value `true`. Its label key is `anthropic-org-` followed by the organization UUID in lowercase, without the `org_` prefix, giving `anthropic-org-<ORGANIZATION_UUID>`. This is called the organization label.